Claude Opus 5.6 accepts a task budget on five of the six platforms that offer the beta: the Claude API, Claude Platform on AWS, Claude Models on Google Cloud (Anthropic managed), Claude Models on Google Cloud (Google managed) and Microsoft Foundry (hosted on Anthropic). A task budget is an advisory token total for an agentic loop, sent through the Messages API with the `task-budgets-2026-03-13` header. The exception is Microsoft Foundry (hosted on Azure), where the Opus models listed are Claude Opus 5.5, Claude Opus 5 and Claude Opus 4.8.